**Shared components and slash menu labels drawn by mods**

One Claude Code mod, meaning extension code in a plugin, can draw a component and leave it open for other mods to wrap, give a new style or swap out entirely; the call for that is `$.ui.render`. A mod that wants to draw the label a command shows in the slash menu uses `CommandRow`. Version 2.1.333 of November 30, 2026 introduced the pair.